**An algorithm switch reaches refreshed ID tokens**

An algorithm switch, such as moving an app from ES256 to RS256 in the Claude Console, changes more than new sign-ins. Refreshes in signing in with Claude, a Beta Service, follow the same setting. Once the switch has taken effect, a refresh returns an ID token signed with the new algorithm, and this holds even for people who signed in before the change.